A reviewer reading a drafted playbook in Anthropic's On-Call Kit can see how many past incidents stand behind each claim, because every mined claim is annotated with a count such as `(seen 2×, unverified)`. The kit calls this annotation a provenance tag. Teams do not write the playbooks from scratch. Setup reads their postmortems, alert threads and pager history, produces drafts based on how the team really handled those incidents, and leaves the review and correction to the team.